A customer's OAuth tokens in Claude Platform Linked billing (beta) belong in a secret store that only the service that refreshes them can read. Keep the access token, the refresh token and both expiry times there. The access token lets whoever holds it bill that customer until it expires. A leaked token calls for two steps in order: unlink the customer, then link them again. A lost refresh token calls for linking the customer again.